**Trimming the allowlist for npm, bun or self-distributed Claude Code**

An organization that ships its own Claude Code binaries, or installs through npm, can drop only a small part of the network requirements. Its end users have no need for the native installer and auto-updater traffic that goes to `downloads.claude.ai`. The remaining host uses on the allowlist don't depend on how Claude Code was installed and still apply. Installs through npm or bun also have to fetch the package from a registry, so unless the organization runs a mirror of it, they need access to `registry.npmjs.org`.